**Which List Vaults request fits your platform?**

The beta List Vaults call, `GET /v1/vaults`, has example requests for three platforms. What differs between them is the URL and the way of authenticating. What stays fixed is the pair of headers `anthropic-version: 2026-10-21` and `anthropic-beta: managed-agents-2026-04-01`, which all three examples send.

If you hold an Anthropic API key and call the Claude API directly, pass the key as a bearer token:

```bash
curl https://api.anthropic.com/v1/vaults \
    -H 'anthropic-version: 2026-10-21' \
    -H 'anthropic-beta: managed-agents-2026-04-01' \
    -H "Authorization: Bearer $ANTHROPIC_API_KEY"
```

For Claude Platform on AWS, the request goes to a regional host and is signed with AWS SigV4. It also carries a session token and a workspace ID as headers:

```bash
curl https://aws-external-anthropic.$AWS_REGION.api.aws/v1/vaults \
    -H 'anthropic-version: 2026-10-21' \
    -H 'anthropic-beta: managed-agents-2026-04-01' \
    --aws-sigv4 "aws:amz:$AWS_REGION:aws-external-anthropic" \
    --user "$AWS_ACCESS_KEY_ID:$AWS_SECRET_ACCESS_KEY" \
    -H "x-amz-security-token: $AWS_SESSION_TOKEN" \
    -H "anthropic-workspace-id: $ANTHROPIC_AWS_WORKSPACE_ID"
```

On Google Cloud (Anthropic managed), the project and workspace are part of the path, and the bearer token comes from `gcloud`:

```bash
curl https://claude.googleapis.com/v1/projects/$ANTHROPIC_GOOGLE_CLOUD_PROJECT/locations/global/workspaces/$ANTHROPIC_GOOGLE_CLOUD_WORKSPACE_ID/invoke/v1/vaults \
    -H 'anthropic-version: 2026-10-21' \
    -H 'anthropic-beta: managed-agents-2026-04-01' \
    -H "Authorization: Bearer $(gcloud auth application-default print-access-token)"
```

List Vaults defines three headers, each marked optional: the string `anthropic-version`, the array `anthropic-beta` (of AnthropicBeta values) and the string `anthropic-workspace-id`. Of the three examples, only the AWS one sends the workspace header. The Google Cloud example names its workspace in the URL, and the direct Claude API example names no workspace at all.